**Same `max_tokens` for every eval, or should it vary?**

It varies by task in the Claude Cookbook recipe "Building evals" (March 3, 2024), which uses the Anthropic Python SDK. The recipe has two evals and gives each its own value in the `client.messages.create` call.

The first eval asks Claude how many legs an animal has, wants only an integer back, and is graded by code:

```python
response = client.messages.create(model=MODEL_NAME, max_tokens=5, messages=messages)
```

The second eval asks open-ended questions, such as designing a workout, and its free-form answers are meant for a human grader:

```python
response = client.messages.create(model=MODEL_NAME, max_tokens=2048, messages=messages)
```

So the integer-only task gets 5 and the free-form task gets 2048. `MODEL_NAME` is set to `"claude-opus-4-8"` for both.